An explicit "N/A", not a placeholder, marks the IP areas that a specialist doesn't practice. If a user chooses only "Patents (prosecution)" during setup, the resulting practice profile is specific to patent prosecution instead of being a generic document left unfilled everywhere. The chosen areas are stored under the label `Practice area mix:` beneath the heading `## IP practice profile`. This recording rule is part of the cold-start-interview skill in ip-legal, a plugin published in Anthropic's claude-for-legal GitHub repository.